`BetaManagedAgentsBedrockAgentListItem` is the type of each entry in the `data` array that the beta List Agents endpoint for Claude Managed Agents on Amazon Bedrock returns. An item has `type` set to `"agent"`, along with `id`, a human-readable `name`, `model`, `version`, `resource_arn`, `created_at`, `updated_at` and `archived_at`. One item looks like this:

```json
{
  "id": "agent_011CZkYpogX7uDKUyvBTophP",
  "archived_at": null,
  "created_at": "2026-03-15T10:00:00Z",
  "model": {
    "id": "us.anthropic.claude-sonnet-5-5"
  },
  "name": "My First Agent",
  "resource_arn": null,
  "type": "agent",
  "updated_at": "2026-03-15T10:00:00Z",
  "version": 1
}
```